**Three request mistakes that look alike in Claude Tag**

Sending 150 items in a `match` list, sending a path pattern of 2,000 bytes, and changing an allow rule to block while omitting `ports`, `methods`, or `path_patterns` are different mistakes with a matching symptom. Lists must hold 1–100 items, patterns must be 1–1,024 bytes, and a switched `action` needs all three companion fields. For any of these errors on a Bundle's domain entry, the Claude Tag API (beta, Claude Enterprise organizations only) responds with status `400` and leaves out the error code.